A scientist who wants structured training in using AI for research, and who has roughly three hours to spend, can find it on Claude Academy. The program runs to 40 lessons and aims to build an AI-fluent approach to scientific work. Learners should know that no completion badge comes with it and that it carries a beta label. Its title is AI Fluency for Scientists.